Security posture activities can reach you late from the Compliance API Activity Feed, so a detection window based on `created_at` can miss them. A security information and event management (SIEM) rule should normally cover everything stored since its last completed run. That requires recording the moment you stored each activity, a value of your own that is not an Activity Feed field. Anthropic's sample rules call it `stored_at`.